**What an Enterprise Admin API key can do with private projects' tags**

The Enterprise Admin API key that a primary owner creates in claude.ai can read and set project tags on private projects, not only on others. Its access is wider than that of a person. Reading uses the `read:project_tags` scope for `GET` requests, and setting uses `write:project_tags` for `POST` requests. The project tag endpoints are in beta for eligible Claude Enterprise organizations.